**Q: Honestly, the notice privacy-legal shows non-lawyers during setup sounds like standard legal boilerplate. Isn't it just a disclaimer?**

The `cold-start-interview` skill says otherwise. In the privacy-legal plugin from Anthropic's claude-for-legal repository, the notice scripted for non-lawyer users states, "This isn't a disclaimer." It presents itself as the plugin knowing the difference between two things: what it is good at, which it lists as research, organization and structure, and licensed legal judgment about the user's specific situation, which it says a tool can't give. The notice then adds a cost argument in the skill's own words: "A few hours of a lawyer's time at the right moment is usually cheaper than the mistake."